**Designing the failure path for a Rust worker that talks to Claude. What does the SDK already do when a request fails, and what's left for me?**

The Claude API Rust SDK (the `anthropic` crate, beta) retries failed requests itself. Your part is to handle the errors that it returns, and to tell them apart by type. A failed call gives you a `CallError`, an enum whose variants include `Api` and `Timeout`. An API error also has a `kind()` method, which you compare with an `ApiErrorKind` value:

```rust
use anthropic::{ApiErrorKind, CallError};

match client.messages().create(params).await {
    Ok(message) => println!("{}", message.text()),
    Err(CallError::Api(error)) if error.kind() == ApiErrorKind::RateLimit => eprintln!("{error}"),
    Err(error) => return Err(error.into()),
}
```

Printing the message is fine, but never branch on its wording.